**Our scanning flag comes back true, so every skill and plugin that anyone uploads gets a security check, correct?**

Not every one. The boolean `claude_ai_skill_plugins_scanning_enabled`, returned by the Compliance API's GET `/v1/compliance/organizations/{organization_id}/settings` endpoint, reports whether skills and plugins are scanned for security concerns at upload time. It has an exception tied to roles: when a member's custom role does not include scanning, that member's own uploads go unscanned.

The endpoint returns organization-level effective settings, so a true value alone cannot confirm that a particular person's upload was scanned. For that you also need to know whether the uploader's custom role includes scanning.